**A conversation about a plugin that won't fit in a Claude Tag Bundle**

**Priya:** One of our Claude Tag Bundles holds 230 plugins. I added one through the Claude Tag API and got `400` with `plugin_limit_exceeded`.

**Tomas:** An update sends the whole `plugin_ids` list, and once it includes a new plugin, the list can have at most 200 distinct IDs. Yours had 231.

**Priya:** Yesterday I sent all 230 back and it worked.

**Tomas:** Nothing was new. A list over 200 is accepted unchanged or shortened.

**Priya:** Then I'll move half into a second Bundle and attach both to the channel.

**Tomas:** Each request would fit, but the session wouldn't gain anything. A Claude Tag session stops loading at 200 plugins, counted over every Bundle it has.

**Priya:** So I drop 31 and add the new one in a single call.

**Tomas:** That makes exactly 200. Check first whether the organization has restricted changes. If it does, a call that adds and removes together is refused as a whole, and plugins you remove separately might not go back in.

**Priya:** There's also an old Bundle I'd like deleted. A channel rule applies it to channels by name.

**Tomas:** In claude.ai, organization owners and Claude Tag admins create, edit, and delete Bundles, but that one needs an owner because of the channel rule. Channel managers and on-call members can make only limited changes to some Bundles.

**Priya:** Can our other team's account use this API?

**Tomas:** Only if it's a Claude Enterprise organization. The API is also still in beta.